**Somebody on a forum posted a "leaked" Claude Sonnet 5.6 system prompt from the Claude app. I figured Anthropic keeps that secret. Should I trust the leak?**

There is no need to rely on it, because the prompt isn't secret. Anthropic publishes the system prompt that Claude Sonnet 5.6 uses on claude.ai and the Claude apps. You can find it in the system prompts release notes at https://platform.claude.com/docs/en/release-notes/system-prompts/claude-sonnet-5-6.

A system prompt is the set of instructions that a model receives ahead of the user's messages. Keep the scope in mind when you read the published text: it is the prompt for this specific model, Claude Sonnet 5.6, on claude.ai and the Claude apps. Compare the forum post against that page if you want to check its accuracy.